**Can't find an "Add IP range" button in the Claude Console. A coworker's screenshot shows one. What am I missing?**

That screenshot is from claude.ai. The IP allowlist (beta) labels the button **Add IP range** there, while the Claude Console calls it **Add entry**. The steps after the click are identical. Type one address or range, or several separated by commas, and press Enter:

```
203.0.113.5, 203.0.113.0/24, 2001:db8::/32
```

Then click **Save** and confirm.

Before saving, make sure the list includes each network that your servers, your CI, and your users connect from. The network you're connecting from at that moment belongs on the list too, since covered requests from unlisted addresses are denied.